**I administer Claude Tag for our company. "I hit API rate limits" now shows up all day in many Slack channels, not just occasionally. What can I do?**

Constant recurrence across channels means your organization's sustained traffic is above its Claude API rate limits. As an admin, you have two options: stagger heavy use, or contact your account team about limits.

An occasional rate-limit message is a different case. A single task sends many API requests in short bursts, so an isolated message can appear at any time and doesn't indicate a misconfiguration. In individual threads the work isn't lost, and users can wait for the automatic retry, or wait a moment and mention Claude in the same thread.